**`$.http.fetch` response body limit**

`$.http.fetch` in a Claude Code mod reads up to 4 MiB of a response body. `text` holds the first 4 MiB, and the rest isn't read. If the `Content-Length` header declares more than that, the call rejects instead, with a reason that ends `is over the 4194304-byte limit`. The call ignores the header on a 204, 205, or 304 response (Claude Code v2.1.299 or later) and when its last request after any redirects uses `HEAD` (v2.1.296 or later).